A travel-itinerary startup moved its homepage and is waiting on Anthropic's verdict. Marketing wants to know whether a sign-up campaign can run once the answer arrives, so the developer needs to plan for both results.

The product uses a Linked billing app from the Claude Platform OAuth beta, and a review of a change to a live app ends in one of two ways.

- **Approved:** The app goes live again, and any eligible customer is able to link. The Claude Console hides the **Test users** list, and the testing cap rules, such as the required spend cap of $50 USD or less, end.
- **Not approved:** The status switches to **Not approved**. Only test users can make new connections, and the testing cap rules continue.

The campaign therefore depends on approval, because a rejection keeps new customers outside the test list from linking.